**We have no developers. Can we still get an internal tool built on our Millentic data through Claude?**

Yes, the Millentic connector for Claude is presented as a way to build internal apps without a development team. You describe what you need, and Claude builds it as a Millentic Interface, which is the form an internal app takes in Millentic. The marketplace listing offers three examples of what a user might describe: an order follow-up tool, a supplier portal, and a stock overview for the warehouse. In each case the starting point is your description of the app, and the outcome is an Interface.